An agent running a script from an Agent Skill wants two things: results it can parse cleanly, and access to warnings or progress messages when those are needed. Writing the two kinds of text to different streams gives it both. The structured data, such as a JSON result, belongs on standard output (stdout), and every diagnostic message, progress reports and warnings included, belongs on standard error (stderr).